# Memo to engineers who share our AWS account

**Subject: the Amazon S3 bucket for Enterprise Frontier Safeguards**

Our account now hosts a bucket for customer-owned storage, part of Anthropic's Enterprise Frontier Safeguards (EFS, in beta). It holds a workspace's Sealed Safety Data. Four points affect people who work here.

**Your permissions may reach the data.** If you can create IAM roles in this account, or you hold wide Amazon S3 and AWS KMS permissions, you are able to read the Transcripts and Safety Case files, delete files, and cut off Anthropic's access to the bucket.

**One naming prefix is off limits.** The bucket policy refuses every IAM role whose name starts with `anthropic-efs-`, apart from the roles that belong to this bucket's setup. Leave that string out of the names and the paths of roles that you create. The rule includes any role used to deploy the CloudFormation or Terraform setup file, so a deploy role named `anthropic-efs-deployer` would be refused.

**Some files disappear by design.** Lifecycle rules from the setup file expire Transcripts and Safety Case summaries after 28 days, and their earlier versions are deleted 3 days later. The other Safety Case files, our team's responses among them, expire after 2,555 days (about 7 years). Each of their earlier versions remains for 2,555 days from the moment it stops being current. A missing two-month-old Transcript is expected, whereas a missing response of the same age isn't explained by these rules.

**A second bucket needs its own resources.** Another Anthropic organization can place its bucket in this account, provided that it has a bucket and a KMS key of its own. Every bucket also gets a separate stack or, with Terraform, a separate folder.